**We use "Ask each time" for flagged messages in Claude Code. What happens in our scripted runs, where nobody can answer, and when I'm on my phone?**

With **Switch models when a message is flagged** set to **Ask each time**, Claude Code normally pauses when a safety classifier flags a request that would switch models, and lets you either take the fallback model or edit the prompt and retry. In non-interactive mode, and in SDK integrations that can't display that prompt, the flagged request ends the turn with a refusal instead.

Your phone has a different limit. In cloud sessions on the mobile app, editing and retrying isn't supported. You can switch models there, or continue the session from a desktop browser or the desktop app.